A front-end developer wants Claude Code's CLI to start with its Chrome connection ready on days she tests web pages, and without it when she works on server code. Editing a setting back and forth has become tedious.

`CLAUDE_CODE_ENABLE_CFC` controls how a CLI session starts: `1` starts it with Chrome integration on and `0` starts it with the integration off. The variable overrides the `claudeInChromeDefaultEnabled` setting, while the `--chrome` and `--no-chrome` flags override both the variable and the setting. In her testing terminal she runs:

```bash
export CLAUDE_CODE_ENABLE_CFC=1
claude
```

For a single session there without the browser, `claude --no-chrome` wins over the exported value. Putting `1` in the repository's settings wouldn't work, because Claude Code ignores that value in project and local settings.